**Code review: a scheduled EFS status check in Python**

This function comes from a platform that provides Enterprise Frontier Safeguards (EFS) to its customers. It receives a customer's user profile, already retrieved, and the team's own record of whether it removed that customer's eligibility mark.

```python
def next_action(profile, mark_removed):
    efs = profile.programs.efs
    if efs is None:
        return "expected"
    if efs.status == "rejected":
        return "move traffic off EFS"
    return "ok"
```

**Comment 1: `mark_removed` is never used.** A `None` value is expected only after the team has taken off the mark. If the mark was left alone, the customer has no status and the case needs follow-up.

**Comment 2: only one part of the status data is read.** EFS status information covers status values, features and the change event. The function ignores features, so an `inactive` feature that the product depends on goes unnoticed. With the mark still in place, that goes to the Anthropic account team. The change event, `user_profile.program_status_updated`, could trigger an earlier check on Claude Platform, but it does not report every change, so the schedule stays.

**Comment 3: offboarding has more than one action.** Ending EFS for a customer involves moving their traffic, removing the eligibility mark, or deleting the user profile. The `rejected` branch correctly picks the traffic move.

**Comment 4: plan for a deleted profile.** Because a platform may delete the user profile when it ends EFS for someone, the caller may have no profile to pass in. When a lookup follows a change event, a 404 error means the profile was deleted.

**Comment 5: ZDR customers differ.** Customers who get zero data retention (ZDR) instead of EFS follow the rules for stopping ZDR in place of the `rejected` and `inactive` handling.